**How chatbot.md is generated and what it is for**

`chatbot.md`, the Zoom Chatbot API reference in the rest-api skill of the partner-built Zoom plugin for Claude (Anthropic's `knowledge-work-plugins` repository), states that its endpoint methods and paths are generated from the official Zoom API Hub `paths` object. The file is intended for endpoint discovery and inventory. It contrasts itself with the skill's `examples/` folder, written in the file as `../examples/`, which is meant for orchestration patterns and should not be treated as the canonical source of path names.